Encrypted copies of prompts and responses, held in Cloud Storage buckets inside a customer's own Google Cloud project, are the storage arrangement of one Claude offering on Google Cloud's Agent Platform. That offering is Enterprise Frontier Safeguards (EFS), currently in beta. The copies correspond to the prompts and responses that EFS covers, which means that batch prediction and any endpoint or model missing from the account team's setup guide are left out. Traffic containing protected health information (PHI) is not to be used with EFS.